When new work should look like what a project already has, tell Claude Code which example to study. For code, that can be the current webhook handler, examined before a payments handler is built the same way. For comments, try `find the public functions in src/auth/ without JSDoc comments and add them, matching the style already used in the file`. For prose, name a folder of past documents whose structure and voice the draft should follow. The prompt library titles are "Follow an existing pattern", "Generate docs for undocumented code" and "Draft a document from past examples".